**Do Claude Code and the Claude mobile app have separate connector lists from claude.ai?**

No, they share one list. The Connectors Directory is a single catalog of MCP servers, which Claude calls connectors, and it serves every Claude product: claude.ai, Claude Desktop, Claude Mobile, Claude Code, and Cowork. There is no separate store for the command line and another for the phone. The catalog you browse on claude.ai is the same one that Claude Desktop, the mobile app, Claude Code, and Cowork use, and the MCP servers listed in it work across all five products.